**Decision guide: reuse library content or generate new slides with auxi**

auxi is a Claude marketplace plugin that gives Claude direct access to a user's open PowerPoint presentation by way of the auxi add-in. Besides checking brand compliance, it offers two ways to put content into a deck: inserting bios, tombstones and library slides, or generating new slides. Two questions help in choosing between them.

**Does the content already exist in the organization's content library?** If the deck needs team bios, deal tombstones or slides that the organization keeps in its library, Claude can insert them. The plugin's listed tools with names that point to this work are `get_asset_folders`, `get_bio_filters`, `get_tombstone_filters`, `insert_asset` and `insert_bios`. If the content does not exist yet, the route is to have Claude draft new slides.

**Has an admin set up the library in auxi?** Inserting bios, tombstones and library slides requires that setup. Where it has not been done, an admin has to complete it before Claude can insert any of the three.

For new slides, the listing names Darwin, and ten tools carry that prefix. Four have "slide" in the name: `darwin_add_slides`, `darwin_fill_slides`, `darwin_generate_slides` and `darwin_image_to_slide`. The other six are `darwin_pdf_to_powerpoint`, `darwin_rebrand`, `darwin_resize`, `darwin_sanitise`, `darwin_summarise` and `darwin_translate`.

Two more listed tools, `executive_summary` and `find_features`, have neither the Darwin prefix nor a library term in their names. The marketplace listing gives all of these tools as names only, with no individual descriptions.